The reference custom tool loop, an async Python client for Claude Managed Agents that reconnects, restarts and retries failed sends, has a stated scope. It is the place to start for a client that real users depend on when a tool call can need approval, or when a call can take over 325 seconds. Meeting one of the two conditions is sufficient. The alternative, a simple streaming loop that iterates over the session's event stream, does not handle dropped streams or restarts and stops on a tool error or a failed send.